The `smb-onboard` checklist in Anthropic's Small Business plugin fills a connector category by asking what the owner uses, then taking one of three paths in order, said once with the trade-off in one line. If the plugin has the connector, Claude guides the connection. If not, it offers `build-connector`, which checks the connector directory and otherwise connects through Zapier, and states what the connection unlocks and its setup time. If the owner declines Zapier or has no such tool, Claude runs the recipe's zero-connector path (CSV, pasted text) and moves on, naming the category, not a product, when saying what would make it deeper.